To turn a reusable email operation into a button for one specific case, the agent in Anthropic's email-agent demo has to say which action template to run and with what values. A made-up payment reminder in the demo's action-creator skill shows how it does so:

```
{
  templateId: "send_payment_reminder_acme",
  params: { invoiceNumber: "INV-2024-001", amount: "$5,000", daysPastDue: 15 }
}
```

The template is identified by `templateId`, while the invoice number, amount and days past due travel in the `params` object. This pairing is called an action instance. The demo, kept in anthropics/claude-agent-sdk-demos, is for local development only.